A catering company wants an agent that checks ingredient stock, prices menus, and reshuffles deliveries, thinking hard only at the difficult steps. The developer must choose an API, and the shortlist of platforms is Claude Models on Google Cloud (Google managed), Microsoft Foundry (hosted on Anthropic), and Microsoft Foundry (hosted on Azure).

Adaptive thinking suits such work, because Claude determines afresh on each request whether to think. On all three platforms, its status is "Available" for the Messages API, and none of them lists Managed Agents for it. The developer should plan on the Messages API, setting `thinking` to `{"type": "adaptive"}` where it is off by default.

Managed Agents is listed for adaptive thinking elsewhere, on the Claude API, Claude Platform on AWS, and Claude Models on Google Cloud (Anthropic managed). In Managed Agents, adaptive thinking is always on.